**Getting fewer approval prompts in Claude Science**

If Claude keeps pausing your Claude Science (beta) work to ask for approval, you can have it carry on without a question at every step. Automated safety checks then run ahead of most actions that it takes, though not all of them. To switch this on, open the permission setting in the message box and select **Auto**. A message box with **Chat** and **Cowork** as separate options means the setting hasn't reached you yet.